**Reproducing a bug that depends on the release**

Customers of a help-desk plugin report a crash that appears only with particular library releases, and the vendor wants an agent to reproduce it with exactly those releases installed. In Claude Managed Agents (beta, header `managed-agents-2026-04-01`), the `packages` field of a cloud environment, the agent's sandbox configuration, accepts pinned versions.

The entry format differs by manager: `"sqlalchemy==2.0.30"` for `pip`, `"express@4.18.0"` for `npm`, `"rails:7.1.0"` for `gem` and `"hyperfine@1.18.0"` for `cargo`. A `go` entry looks like `"golang.org/x/tools/cmd/goimports@latest"`, and an `apt` entry like `"graphviz"`. In Python:

```python
environment = client.beta.environments.create(
    name="crash-repro",
    config={
        "type": "cloud",
        "packages": {
            "gem": ["rails:7.1.0"],
            "pip": ["sqlalchemy==2.0.30"],
        },
        "networking": {"type": "limited", "allow_package_managers": True},
    },
)
```

Under `limited` networking, `allow_package_managers` must be `true` alongside `packages`; otherwise the API returns a 400 error.